`traces.enabled` is a read-only Boolean on the `anthropic_telemetry_destination` data source in the Anthropic Terraform provider. Its value tells you whether the OpenTelemetry destination receives traces. A false value does not erase the rest of the configuration: a destination whose `traces.enabled` is false keeps its other settings.